While upgrading a years-old product-description generator, an online bookstore's engineer swaps each broken name for its new equivalent. Two names resist that treatment. They are the speaker-marker constants that the script uses when assembling its prompt text:

```python
from anthropic import HUMAN_PROMPT, AI_PROMPT
```

Version 1.x of the `anthropic` Python SDK removed `anthropic.HUMAN_PROMPT` and `anthropic.AI_PROMPT`, and neither has a replacement name. Other removed names in this release, such as `BetaBase64PDFBlockParam`, map to an identical type under a new name, but these two cannot be fixed by find-and-replace, so the code that depends on them needs rework.

The engineer should also check the model. Code still on Text Completions usually pins a retired model (`claude-2.x` or `claude-instant-*`), which returns a 404 on any SDK version. A model that is still served can stay; otherwise, switch to `claude-opus-5-6` and validate the prompts against it.